**Which bucket names External Storage accepts**

`acme-safety-retention` is a valid name for a bucket registered as External Storage in the Claude API, while `s3://acme-safety-retention` and `gs://acme-safety-retention` are not, because the prefix is left off. A valid name runs from 3 to 63 characters, uses only lower-case letters, digits and hyphens, and has a letter or digit at each end. On Google Cloud Storage, a leading `goog` or `google` anywhere in the name is also ruled out. These rules govern `bucket_name` in the beta call `POST /v1/organizations/external_storage`, sent with `anthropic-beta: efs-2026-10-01`.